# Cheat sheet: seeing effort, thinking and usage in Claude Code

Claude Code offers different routes to session information depending on who needs it: a skill, a status line, or a person at the keyboard. All of the routes here arrived in April 2026.

**For a skill: `${CLAUDE_EFFORT}`**
- Arrived in Claude Code 2.1.120 (April 28, 2026).
- Written in the skill's content, it refers to the current effort level.
- Example line: `Adjust the depth of this checklist to effort level ${CLAUDE_EFFORT}.`

**For a status line: `effort.level` and `thinking.enabled`**
- Arrived in 2.1.119 (April 23, 2026).
- Both fields were added to the JSON that the status line reads from stdin.

**For a person: `/usage`**
- Version 2.1.118 (April 23, 2026) folded `/cost` and `/stats` into `/usage`.
- The two older commands were kept as typing shortcuts, and each opens the relevant tab.

**For a person in the VS Code extension: `/usage` as a dialog**
- In 2.1.120 the command began opening the native Account & Usage dialog, replacing the plain-text session cost it used to return.
- The same release made the extension's voice dictation follow the `language` setting in `~/.claude/settings.json`.

The effort level is thus reachable under two names that are not interchangeable. Skill authors write the placeholder `${CLAUDE_EFFORT}` and need 2.1.120, whereas status line authors read the JSON field `effort.level` and need only 2.1.119.